To get an early idea of where a part might bend or break, a person designing a 3D model with Claude can run a stress test, and a simulation is available for watching how the design behaves. The result is only an estimate, Anthropic cautions, so anything that holds weight or affects safety should be tested in real life as well. Both tools belong to the "Try it" step of the Claude 3D Builds beta.